In Anthropic's commercial-legal plugin (claude-for-legal repository), the saas-msa-review skill begins its SaaS overlay with auto-renewal mechanics. It describes a missed renewal notice window as the single most common way a SaaS deal goes wrong. Claude checks four elements against the team's `SaaS positions`: renewal term length (same as initial, longer, multi-year auto-convert), the notice-to-cancel window in days before renewal, the notice method (email, written notice to legal, portal-only, certified mail), and price on renewal (same, CPI-capped, then-current list, uncapped discretionary).